"If the tool saves my people hours, where do the hours go?" A finance director reviewing an automation proposal asks this because saved time can vanish without a trace, and he wants a real example of it being spent on something.

Impel, which builds AI solutions for automotive dealers and manufacturers, gives one in Anthropic's customer story about the company. Its support team uses Claude-based triage agents that read open cases against account history and draft resolution notes. The time that support reps reclaimed goes to platform migrations and to what Britt DeJohn, Impel's SVP of Operations, calls "plenty of side quests."

That use matches a problem Impel had earlier: each quarter brought strategic projects nobody was free to run. The same reps also handle 20% more cases with the agents, according to the story.